A food-delivery company is switching the certificate setup on the MCP tunnel in Claude Enterprise that connects to its order-lookup server. The new install's containers started without errors, and an engineer wants to shut down the old install right away.

Running containers are not the signal to proceed. When changing a tunnel's certificate option, the team continues only when the second install passes the setup page's tool call test. A stack can look healthy while each request fails, because the proxy can't detect a server certificate that the tunnel doesn't trust. After the test passes, the team moves any added hosts to the second install and then removes the first install. The exception is a first install that had to be removed early, before the second was set up, in which case it is already gone.